Priya has joined an IT team that manages how Claude behaves in the company's Slack channels, and she has been asked to write typed models for an internal admin tool. She wants one place that names the objects she will send and receive.

That place is the beta Claude Tag reference at `https://platform.claude.com/docs/en/api/beta/organization/claude_tag`. It defines the object types for Claude Tag settings on Slack channels and workspaces, such as `BetaClaudeTagSettings`, `BetaClaudeTagSettingsCreate` and `BetaClaudeTagSettingsUpdate`. It also defines error-detail objects, each carrying an `error_code` string. `BetaBundleLimitExceededErrorDetails`, for instance, has this shape:

```json
{"error_code": "bundle_limit_exceeded"}
```

Priya can write one model per settings type and one per error-detail object, using the fixed `error_code` value to tell the error objects apart.